Suppose a Claude API telemetry destination (an OpenTelemetry export target) has five headers and an update sets a new value for just one. The four untouched values are each counted as 4,096 bytes, since their true lengths are unreadable, and together they already reach 16,384 bytes. The way around this is to resend those four values alongside the changed one. This counting applies whenever the `headers` parameter of Update a Telemetry Destination sets a value, and the merged result has to meet the create-time header limits.